Fewer than 15 agents became the default aim for dynamic workflows in Claude Code on July 24, 2026, when version 2.1.219 made medium the default size guideline. The guideline is advisory. A user wanting a different size or an unrestricted workflow picked it in `/config`, under Dynamic workflow size. That row disappeared from `/config` whenever a settings file defined the guideline, which any settings file could do through the new key `workflowSizeGuideline`.